**Five Mistaken Beliefs About Checking Evals**

Developers who compare prompts or models on the Claude API rely on evals, which are scored sets of test cases. Several beliefs about them cause trouble.

**"An astonishing score gap is a finding about the model."** More often it is a bug in the eval. Auditing for an hour beforehand routinely spares days of pursuing phantom differences.

**"Health checks are for after someone complains."** For a new eval, the checks are construction requirements: the runner, grader and case set should meet them by default. For an eval received from someone else, the same checks form a verification pass to complete before building anything on top.

**"A big case set is too expensive to check exhaustively."** A short script can load every case cheaply. Among other things, it should validate the schema, count missing fields and flag obviously malformed rows. Scripted checks reveal skew, duplicates, truncation and broken rows no matter how many cases there are.

**"Model-assisted auditing means pasting all the cases into one prompt."** The per-case LLM auditor works differently. It gives each case an isolated model call with a tight audit prompt, collects a structured verdict per case, and aggregates the results. It suits sets beyond a few hundred items. Because 2,000 cases mean roughly 2,000 cheap-model calls, the auditor should be offered with a cost estimate and run only once the owner agrees.

**"The auditor's flags are rulings."** The checks are phrased as direct instructions, but the report to a person should consist of observations and suggestions. An eval's author nearly always holds context that explains a choice an outsider would flag.